A developer at a property management firm wants an agent to draft maintenance schedules. Her first design sends one request and waits for a finished answer, which leaves her no way to watch the work, add instructions, or reply when the agent needs something.

Claude Managed Agents, which is in beta, communicates through events, and that model covers all three needs. She opens a stream on the session to follow what happens. She sends events into the session to direct the agent. When the session pauses for input, she answers it. In the Python SDK, `client.beta.sessions.events.stream(session.id)` opens the stream and `client.beta.sessions.events.send(session.id, events=[...])` delivers her events. A pause appears on the stream as a `session.status_idle` event, meaning that the agent has stopped and is waiting for input.